**Why extra explanation costs waiting time**

Suppose an app built on the Claude API shows users a decision plus one line of reasoning. Any further paragraphs the model produces delay the result, since output is generated sequentially, one token after another. Thinking tokens are generated the same way, so they count as well as visible text. Trimming either kind reduces the wait for the complete response, the latency measure called time to last token, or TTLT.